One hundred characters is the length of the message preview gathered for each rule when hookify rules are listed. Alongside that excerpt from the start of the message, four frontmatter fields are extracted from the rule file: `name`, `enabled`, `event` and `pattern`. The file itself is opened with the Read tool. These per-file instructions to Claude form step 2 of `/hookify:list`, a command in the hookify plugin of Anthropic's claude-plugins-official repository.